**Q: Do the browser tool use blocks in the Claude Messages API each have their own layout, or can I parse them the same way?**

For the browser actions `file_upload`, `find`, `form_input` and `get_page_text`, the set of fields is the same. A tool use block records a tool call, and the four types here are `BrowserFileUploadToolUseBlock`, `BrowserFindToolUseBlock`, `BrowserFormInputToolUseBlock` and `BrowserGetPageTextToolUseBlock`. Each one carries six fields:

- `type`, which is `"tool_use"` and defaults to that value
- `id`
- `caller`
- `input`
- `name`, which holds the action's name
- `toolset_name`, which is `"browser"`

The blocks differ in the value of `name` and the type of `input`. A `find` block has `name: "find"` with a `BrowserFindInput`, while a `form_input` block has `name: "form_input"` with a `BrowserFormInputInput`.